**Local sessions in Anthropic's Compliance API**

Anthropic's Compliance API uses the term *local session* for a specific kind of activity. It is a session that a user ran on their own computer, in a Claude app, while signed in with their organization account. The definition has three parts: the place is the user's own machine, the software is a Claude app, and the sign-in is the account that belongs to the organization.

Two response objects carry this same description. `LocalListResponse` and `LocalRetrieveResponse` are each defined as "A session that a user ran on their own computer in a Claude app while signed in with their organization account." The names differ, but the thing being described is identical in both.

These names echo two read operations. The first is the listing call:

```
GET /v1/compliance/apps/sessions/local
```

It lists local sessions, and its reach is tied to the caller's key: the listing runs across the organizations that the key may read. The path holds no placeholder for a session.

The second operation narrows the view to a single item:

```
GET /v1/compliance/apps/sessions/local/{local_session_id}
```

Here `{local_session_id}` stands for the identifier of the session being requested, and the call retrieves that one local session. The retrieval path is the listing path with one more segment added at the end, and both calls use the GET method.